# Glossary of short-lived gateway credentials in self-hosted Claude Managed Agents

These terms apply to a self-hosted Claude Managed Agents server that runs with `inference.provider: gateway` and `inference.credentials.supplier: oauth_exchange`, the supplier that gives a model gateway short-lived tokens.

**Assertion callback.** The HTTP endpoint that returns a signed assertion to the server. Its address goes in `inference.credentials.assertion.url` (`CMA_INFERENCE__CREDENTIALS__ASSERTION__URL`). That setting is required, and so is `inference.credentials.assertion.auth.type`, which says how the server authenticates to the callback.

**Exchange.** The optional step in which the server trades the assertion for a token at the OAuth token endpoint named in `inference.credentials.exchange.token_url`. The `exchange` settings are optional as a group. When they are left out, the gateway receives whatever the callback returned.

**Forwarded metadata.** Values from a session's metadata that the server passes to the callback, where they appear as `session.metadata` in the request body. `inference.credentials.assertion.forward_metadata` chooses the keys, and it has none by default. The API caller wrote these values, so check them against your own records.

**Token lifetime.** How long the server considers an exchanged token valid. `inference.credentials.exchange.expiry` decides where the server reads it. The default, `expires_in`, takes whichever comes sooner: the response's `expires_in` or the token's `exp` claim. The value `jwt_exp` uses the `exp` claim alone.

**Renewal margin.** The time before expiry at which the server stops using a cached token and gets another for the next model call. It is set by `inference.credentials.renew_before` (`CMA_INFERENCE__CREDENTIALS__RENEW_BEFORE`), which defaults to `90s`. The margin is also a minimum: the server refuses any token that is valid for less than this value, so keep it below your tokens' lifetime.